Omar maintains a command-line tool with a "branch this chat" command, and users report raw tracebacks when they mistype an ID. The command wraps `fork_session()` from the Claude Agent SDK for Python, which copies a session's transcript into a new session and signals problems with two exception types.

`ValueError` covers four cases: `session_id` is not a valid UUID, `up_to_message_id` is not a valid UUID, the session contains no messages, or `up_to_message_id` matches no message in the transcript. `FileNotFoundError` means the session itself could not be found. Omar catches both:

```python
from claude_agent_sdk import fork_session

def branch(session_id, message_id=None):
    try:
        return fork_session(session_id, up_to_message_id=message_id).session_id
    except ValueError:
        print("Invalid UUID, empty session, or no such message")
    except FileNotFoundError:
        print("No session with that ID was found")
```